Before a captain hands a fantasy-cricket team over to someone else, the league's site wants some evidence of a recent login. The developer added `max_age` to the Claude login request, then tried `prompt=login`, and testers still passed through without signing in again.

That is expected in signing in with Claude, which is in beta and can change. Neither `prompt=login` nor `max_age` makes the person sign in to Claude again, so sending them proves nothing about freshness.

What the app can learn is when the person last signed in. Request the `openid` scope to get an ID token, then read its `auth_time` claim (a claim is one named value in the token). The league's own code can compare `auth_time` with the current time and decide for itself whether the handover goes ahead.